A form builder at a jingle-writing startup validates model settings against each field's description. It lets users enter 1 for the nucleus-sampling box because the description of `top_p` allows 0.99 or more. Requests to Claude Sonnet 5 on Claude API version `2023-06-01` then fail with a 400 error.

On Claude 4.7 and later models, a `top_p` of 1 returns that error despite the description. In this API version, Claude 4.7 and later models and Claude Mythos Preview accept exactly one value for each of two parameters: `temperature` 1 and `top_p` 0.99. They accept no `top_k`. The form should lock the box to 0.99 or leave `top_p` out of the request. It must also avoid sending `temperature` 1 and `top_p` 0.99 together, since a request with both parameters returns a 400 error.